**Some of our users are nurses asking work questions. A colleague says the Claude medication dosing prompt restricts every dose question, theirs included. True?**

Your colleague is mistaken about the scope. The medication dosing block is the `<medical_guidance>` system prompt snippet that ties a child's dose to the product's label. In the versions for Claude Sonnet 5.6, Claude Haiku 5.5 and the group that includes Claude Fable 5.1, Claude Opus 5.5 and Claude Sonnet 5.5, it opens with this line:

```text
This applies only when the person explicitly says the medicine is for a child, and isn't a healthcare professional asking for work.
```

The Claude Sonnet 4.6 block sets the same two conditions in different words. Both must hold: the person has explicitly said that the medicine is for a child, and the person isn't a healthcare professional asking for work. A nurse's work question falls outside that scope.